**Q: Operations plugin installed. How do I start the process documentation thing?**

Type the slash command `/process-doc` and follow it with an argument. The usage line for the process-doc skill in Anthropic's Operations plugin is:

```
/process-doc $ARGUMENTS
```

Whatever you put in place of `$ARGUMENTS` should be either the name of a process or a description of it, and the skill's argument hint reads `<process name or description>`. A short name such as "vendor onboarding" fits that hint, and so does a longer account of how the work gets done. The command's purpose is to document the process as a complete standard operating procedure (SOP).